When a teacher's standard code finds nothing in the Learning Commons Knowledge Graph, the code is probably written in a different format from the graph's own. The `k12-lesson-differentiation` skill (anthropics/k12-teacher-skills) has Claude learn the right format by searching on topic keywords instead, since those results arrive with genuine `code` values. With the format known, Claude can repeat the original code lookup, which is this call to `find_standard_statement`:

```
find_standard_statement(code=<code>, academicSubject="<subject>")
```